**Claude Fable on long, multi-step work**

Claude Fable pulls furthest ahead of other Claude models on long, multi-step work, according to Lydia Hallie's July 7, 2026 article "Choosing a Claude model and effort level in Claude Code." In Anthropic's testing, it finished jobs that Opus and Sonnet could not reach at any effort level, effort being the setting for how much work Claude does. Fable also has the highest per-token cost, so Hallie advises saving it for work that genuinely needs it.